**Our agent mixes server tools and client tools in one Messages API integration. Does that combination get its own step when switching to Claude Opus 5.6?**

Yes. If you use both server tools and client tools, check your tool loop, the code that handles the model's tool calls from turn to turn. The condition is the mix of the two tool types, and the model you are leaving doesn't matter: the check is listed for every starting model, from Claude Opus 4.1 through Claude Opus 5.5 and from Claude Sonnet 5 through Sonnet 5.6. Run conversations that involve both kinds of tool on `claude-opus-5-6` in a development environment before switching production.